**An MCP server next to an unreadable skill file**

Suppose a plugin version ships an MCP server, and one of its skills has a `SKILL.md` that the server could not read. An unreadable skill or command file can leave some versions unclassified, but not this one. Declaring an MCP server or a CLI settles the question regardless of unreadable files, and anything that counts as one of those also outranks whatever else the version declares. The Claude Enterprise Plugins API therefore reports this version with `reach`, its summary of how far a version extends, set to `remote`.